Grant-rfp-writer, a skill in Anthropic's small-business plugin, lists winning something the organization cannot deliver among the failure modes in its gotchas file. The skill's reasoning is that bad performance damages the past performance record, which it calls "the asset that wins everything afterward." It adds that the harm lasts: for a small organization, one bad record closes a lot of doors for years.